Each garden in a landscape-design app gets its own run of a Claude agent, which produces planting plans and shopping lists. To show a homeowner the right documents, the developer has been asking the agent to put the garden's name in every filename and then matching on that text.

Claude Managed Agents can narrow the listing itself. A run is a session, and the file listing in the Anthropic Go SDK accepts a session ID as its scope. Two fields of `anthropic.BetaFileListParams` are set: `ScopeID` carries the session ID, wrapped in `anthropic.String`, and `Betas` carries the managed-agents beta constant.

```go
files := client.Beta.Files.ListAutoPaging(ctx, anthropic.BetaFileListParams{
    ScopeID: anthropic.String(session.ID),
    Betas:   []anthropic.AnthropicBeta{anthropic.AnthropicBetaManagedAgents2026_04_01},
})
```

The iterator then yields that one session's files, so the app only has to remember which session ID belongs to which garden.